Tide reports for a fishing-charter app come from a Java job that asks Claude to turn a table of numbers into a paragraph. The developer looks for a single string on the response object to paste into the app and does not know where the words are.

In the Anthropic Java SDK, the `Message` returned by `client.messages().create(params)` carries its output as content blocks, available through `response.content()`. The reply is reached by streaming those blocks, flattening each one through `block.text().stream()` so that the text blocks remain, and calling `text()` on each text block.

```java
Message response = client.messages().create(params);
response.content().stream()
    .flatMap(block -> block.text().stream())
    .forEach(textBlock -> System.out.println(textBlock.text()));
```

The name `text()` appears twice with different jobs: `block.text()` is called on a content block, and `textBlock.text()` gives the words that the tide report needs.